**Two refusals that stop a runner from starting behind the Agent Proxy**

A device placed in front of the self-hosted Agent Proxy may turn a Claude Code self-hosted runner away, or the organization's compliance settings may not allow the proxy, which is a matter for your Anthropic account team once the device is ruled out. Either can lie behind a runner exiting at start with `refused the connection (HTTP 403)`. A separate set of causes, those of the `proxy unavailable` error on proxied requests, is what to investigate when the status shown is `(HTTP 503)`.